Standardizing on one model setting is how LEARNINGS.md proposes to end the mismatched model defaults in Anthropic's archived riv2025-long-horizon-coding-agent-demo repository, where `src/config.py` named a Sonnet model and `docker-compose.yml` used a non-Bedrock ID. Either both files are edited to carry the canonical value, or `src/config.py` looks it up at runtime with `os.environ.get("DEFAULT_MODEL")`. The value chosen as canonical is the `Makefile` variable `DEFAULT_MODEL`, which was `us.anthropic.claude-opus-4-6-v1`.